**Which agent to create first in a two-model research team**

To split research between a planner on a large model and a reader on a small one, build the reader first, because the planner's configuration needs the reader's ID. In Claude Managed Agents (beta) with the Python SDK, that takes two `client.beta.agents.create` calls. The first defines "Web researcher" on Claude Haiku 5.5, and the second defines a lead on `claude-opus-5-6` that lists `worker.id` in its `multiagent` block. Claude Sonnet 5.6 suits the worker when it needs more judgment.

```python
# Call 1: the reader (tools and description left out here)
worker = client.beta.agents.create(
    name="Web researcher",
    model="claude-haiku-5-5",
    system="Answer exactly the question you are given.",
)

# Call 2: the planner, pointing at the reader
lead = client.beta.agents.create(
    name="Research lead",
    model="claude-opus-5-6",
    system="Plan the work. Delegate reading-heavy questions to Web researcher.",
    multiagent={"type": "multiagent_20261001",
                "subagents": {"type": "enabled", "predefined_agents": [worker.id, {"type": "self"}]},
                "workflows": {"type": "enabled", "predefined_agents": [worker.id]}},
)
```